# Worked example: testing a disabled telemetry destination

An administrator manages an OpenTelemetry destination through the beta Claude API. The destination is currently disabled, and she wants to know whether it answers before she changes anything.

She begins by reading it, which returns its configuration, state and most recent delivery results:

```
GET /v1/organizations/telemetry_destinations/{destination_id}
```

Disabled destinations can be tested, so she calls the test endpoint next:

```
POST /v1/organizations/telemetry_destinations/{destination_id}/test
```

One span named `anthropic.test` goes to the destination with its registered headers, once and without retries. The response has status 200, but that status does not settle her question, because the endpoint returns 200 whether or not the destination answered with a 2xx status. She reads `result` instead. Its type is either `success` or `failure`, and a failure carries its reason in `error`. Here the type is `failure`.

After reading `error`, she changes the destination's settings with the update call, which can also change its state or the workspaces it covers:

```
POST /v1/organizations/telemetry_destinations/{destination_id}
```

She makes sure that 10 seconds have passed since the first test, since a sooner request for the same destination may receive status 429, and tests again. This time `result` has the type `success`.

Neither test altered the destination's configuration, `state` or `delivery_health`, so it remains disabled until she changes its state through the update call. Had she chosen to retire it, `DELETE` on the same path would have removed the destination and its workspace list.